Two requests fail on the same afternoon for a game studio's build engineer. He asked Claude to read a file from a Google storage bucket, then to call a build vendor's API, and both came back as HTTP 403 with "request blocked: this Google credential only works for requests to Google API hosts".

Claude Tag's federated agent access, which gives Claude a Google Cloud identity that an admin connected, returns this error when the credential is headed to a host that Google doesn't serve. The fix depends on the target. If it's a Google API, as with the bucket, he checks the host Claude used: the credential is attached only to `googleapis.com`, its subdomains, and subdomains of `clients6.google.com`. If the target isn't a Google API, as with the vendor, the request needs a different connection.